Client classes and their dependencies arrive separately when you use Claude on a cloud platform from the Anthropic Python SDK. An extra, the bracketed name in a pip command, adds the dependencies that a platform requires:

```bash
pip install "anthropic[vertex]"
pip install "anthropic[google_cloud]"
pip install "anthropic[bedrock]"
pip install "anthropic[aws]"
```

The classes themselves live in the base `anthropic` package. In the order of those commands, they are `AnthropicVertex`, `AnthropicGoogleCloud` (beta), the pair `AnthropicBedrockMantle` and `AnthropicBedrock`, and `AnthropicAWS` (beta). A sixth class, `AnthropicFoundry` for Microsoft Foundry, has no matching extra because the base install covers it.